**Confirmation prompts in Claude for Word**

*Claude in Word sometimes stops and asks me to confirm before doing something. Can I just click through?*

Read them before you approve. When Claude for Word proposes a risky operation, it asks you to confirm before the operation runs. That check matters because of prompt injection, where malicious instructions hidden in a document's text, comments, tracked changes, headers, or footers trick Claude into unintended actions such as extracting data or altering contract terms. Review each confirmation carefully, especially for content from external sources such as downloaded templates, counterparty files, or files shared via email. Beyond that, use the add-in only with documents you trust.